Swapping only the model name in a Claude API request and starting the clock can time a configuration that would never be released. The candidate Claude model first needs its breaking changes applied, so that the measured run matches what would ship. A test runner or a flag is the place to make those edits. Handling the trial this way treats a latency-driven change of model as what it is, a migration.